**`label_name` doesn't match what Purview shows**

*I assumed the `label_name` from Claude's Compliance API was the official display name from Microsoft Purview, but my join on name drops rows. Why?*

The two aren't guaranteed to match. In a sensitivity label entry, `label_name` is the name stored in the uploaded file, and it can be different from the display name that Microsoft Purview shows for the same label. It can also be missing altogether.

Join on `label_id` instead. That is the label's GUID, and every entry under `purview_sensitivity_labels.labels` has one. To translate each `label_id` into a display name, list your labels in Microsoft Purview and use that list as the lookup. Sensitivity labels in the Compliance API are in beta for Claude Enterprise organizations.